`bundle_target_id` and `id` carry the same value in the response to a Claude Tag detach: the `btgt_` ID of the deleted Bundle target. A Bundle target is one attachment of a Bundle (a named set of access for Claude) to a Slack channel or workspace. The response's third field, `type`, is `bundle_target_deleted`. The Claude Tag API that returns it is in beta for Claude Enterprise organizations only.

```json
{
  "type": "bundle_target_deleted",
  "bundle_target_id": "btgt_011CZkZpBv9yQd6wKhAr8MnU1CZkZwPd5fSj8tMxUr3ZcH",
  "id": "btgt_011CZkZpBv9yQd6wKhAr8MnU1CZkZwPd5fSj8tMxUr3ZcH"
}
```